No exception is raised when rescaling code assumes the wrong resolution tier; every Claude API coordinate just shifts. Take a 1920×1080 upload, which fits a high-resolution-tier Claude model without resizing. The Python helper `resized_size`, which computes the size Claude processes, reports 1456×819 under its standard-tier defaults of `max_edge=1568` and `max_tokens=1568`, so each point is divided by the wrong numbers. Pass the high-resolution limits instead:

```python
resized_size(1920, 1080)                                  # (1456, 819), standard tier
resized_size(1920, 1080, max_edge=2576, max_tokens=4784)  # (1920, 1080), high-resolution tier
```